Claude Opus 4.7 has a recommended order for effort, the Claude API setting for how many tokens the model spends on a response. Coding and agentic use cases start at `xhigh`. Most intelligence-sensitive workloads should go no lower than `high`, and cost-sensitive workloads can step down to `medium`. The top level, `max`, belongs only where your evals (your own quality tests) show measurable headroom at `xhigh`.